A researcher who holds nested ASM JSON and needs rows and columns for a LIMS import, a spreadsheet or a data engineering pipeline has to turn a hierarchy into a 2D table in CSV form. Instructions for that conversion are in a reference file called "Flattening ASM to 2D CSV". It is the flattening guide of the instrument-data-to-allotrope skill, found under `bio-research/skills/instrument-data-to-allotrope/references/` in the Bio-Research plugin of Anthropic's knowledge-work-plugins repository on GitHub.